To get a local copy of Anthropic's Next.js app for analyzing financial data via chat, with its dependencies in place, a developer runs three commands in order:

```bash
git clone https://github.com/anthropics/anthropic-quickstarts.git
cd anthropic-quickstarts/financial-data-analyst
npm install
```

The first fetches the quickstarts repository, the second enters the project directory, and the third installs dependencies. This is how the README of the Claude Financial Data Analyst opens its installation instructions.